Slash commands, agent definitions, skill definitions and MCP server configuration are all optional parts of a Claude Code plugin, kept in `commands/`, `agents/`, `skills/` and `.mcp.json` respectively. Documentation goes in `README.md`. Plugin metadata is the part marked as required, and it lives in `plugin.json` inside the `.claude-plugin/` folder. This layout is the standard structure that the anthropics/claude-plugins-official README sets out for each plugin.